**Why does period_to_date_spend have a fraction, and can I trust a zero?**

*"I parse spend as integer cents and it crashed on \"12050.5\". Separately, an active user showed \"0\". Bug?"*

Neither one is a bug. In a `BetaSpendSummary` from the Claude API's beta organization API, `period_to_date_spend` is what the member has spent so far in the current period, given as a non-negative decimal string in the minor unit of `currency` (cents for USD). Metered usage isn't rounded to whole cents, so the value can include up to three decimal places, as in `"12050.5"`. Parse it as a decimal.

As for the zero, the field reads `"0"` when the spend reading is temporarily unavailable, so it doesn't prove the member spent nothing.